**Q: Hi! After a restart, my loader rebuilds `"content": "Hello"` as a one-item list with a text block, and occasionally one turn becomes two messages. Am I wrecking Claude Sonnet 5.5's saved reasoning?**

Neither change wrecks it. Preserved thinking is the Claude API check that replayed `thinking` blocks still match the conversation that produced them, and it treats these two forms as equal:

```json
{"content": "Hello"}
{"content": [{"type": "text", "text": "Hello"}]}
```

One turn split into several messages is among the smaller cases ignored by `prefix_diff.py`, the Python script that compares consecutive captured requests and skips what the API skips. The script's header lists those cases. Your loader must still keep the text itself intact, since any difference off the ignored list counts as an edit.